A controller notices that the company pays yearly fees for several subsidiaries that no longer do any business. She asks the legal team whether those companies still need to exist.

The health audit in the entity-compliance skill, part of the corporate-legal plugin in Anthropic's claude-for-legal repository, raises that question. Running `/corporate-legal:entity-compliance --audit` flags every entity marked `dormant` for review of whether it should be dissolved. The skill's reasoning is that carrying dormant entities costs money, in annual fees and registered agent fees, and creates ongoing compliance obligations.

Dormant entities whose `formation_date` is older than 5 years are flagged as dissolution candidates. Entities missing a `formation_date` are flagged as a data gap. The report lists dormant entities with their age and, if known, their annual carrying cost. These are flags for review, and the plugin's outputs are drafts on which a lawyer decides.